**Q: Can the PaidSync plugin show me what my competitors are running?**

Yes, through its `competitor-ads-scan` skill. This skill in the PaidSync plugin for Claude is meant for questions about what competitors are running, about competitor ads, about Ad Library research, and about finding new ad angles. It works from named competitors: it reads their ads in Meta's Ad Library and then groups the themes it finds in those ads. If you ask about two rival brands by name, for example, the skill looks at those brands' Ad Library ads and sorts them by theme.